**Q: I'd like to validate overrides client-side before calling Claude Managed Agents. Which attempts to clear a field get rejected with a 400?**

In an `agent_with_overrides` object, where `null` or `[]` clears a field for one session, check for three cases:

1. `model: null` always fails, with the error `agent_model_required`.
2. Clearing `tools` fails when the session's effective `skills` is non-empty, because skills require the `read` tool.
3. Clearing `mcp_servers` fails when the effective `tools` still contains an `mcp_toolset` that references one of the agent's servers.

"Effective" means the value the session ends up with, whether overridden or inherited, so your validator needs the referenced agent version's configuration as well as the request body. For the third case, override `tools` in the same request to drop those entries. `system` and `skills` can always be cleared.